**The Claude GitHub App as author of code work**

The Claude GitHub App is the author of code work that Claude does in Slack channels once an organization has switched from the earlier Claude in Slack to Claude Tag. That work is not authored as the requesting user. Claude Tag starts with no access of its own, and GitHub repositories do not carry over from individual users' linked accounts, so code requests in a switched channel have nothing to clone until an admin configures GitHub access.